**Applied my agent yesterday, closed the terminal. Where's the ID? Need it to start a session.**

Open `claude-lock.json`, the lockfile that `ant apply` (`ant` CLI 1.30.0 or later) wrote. Its `resources` map is keyed by file path, so look up your agent's file and read `id`, which starts with `agent_`:

```json
{
  "version": 1,
  "origin": {
    "base_url": "https://api.anthropic.com",
    "organization_id": "1b0c2a4d-6c1f-4f0e-9a57-2e8d1c3b4a5f",
    "workspace_id": "wrkspc_01JwQvzr7rXLA5AGx3HKfFUJ"
  },
  "resources": {
    "./agents/summarizer.md": {
      "kind": "agent",
      "id": "agent_011CYm1BLqPXpQRk5khsSXrs",
      "version": "1",
      "hash": "d23251c8d99b3613a64f3f8d87f5fad4",
      "stamp": "1"
    }
  }
}
```

Each entry also holds `kind`, `version`, `hash` and `stamp`. At the top level, the file has its own `version` and an `origin` object whose `base_url`, `organization_id` and `workspace_id` say where the Claude API resources live.